**`bedrock-mantle:CreateInference` and `bedrock-mantle:CountTokens`**

These two IAM actions are what Claude Code needs in order to use Mantle, the Amazon Bedrock endpoint that serves Claude models through the native Anthropic API shape. `bedrock-mantle:CreateInference` permits inference, and `bedrock-mantle:CountTokens` permits token counting. Both sit under Mantle's own `bedrock-mantle:` prefix. The standard Claude Code IAM policy for Amazon Bedrock contains `bedrock:` actions such as `bedrock:InvokeModel`, and those do not cover Mantle, so the two actions must be granted to the IAM identity in addition.